**`--skip-profile-grant` in srt on Windows**

`--skip-profile-grant` (`skipProfileGrant: true`) installs Anthropic Sandbox Runtime (srt) on Windows (alpha) without the profile read grant, which makes listed directories of the user profile readable to sandboxed commands. The srt README says not to apply the grant on a computer where more than one person has an account. If the grant is already there, remove it:

```
srt-win profile forget
```

The sandbox works without the grant.